Drafting personalized replies to four kinds of request (order, shipping, tracking and refund) is one of the jobs that a Claude marketplace listing assigns to a Shopify support plugin. The same listing says the plugin spots sales opportunities and picks out questions on three topics: Shop Pay, discounts and product variants. That plugin is Shopify Customer Support by Chatway, which works with conversations in Chatway and cannot directly access live orders.